Building or changing a research conversation from Claude involves conversations, sections and messages, and tools are named for each. For conversations there are `create_conversation` and `duplicate_conversation`. Sections have `create_sections`, `duplicate_section` and `delete_section`. Messages have `create_conversation_messages`, `duplicate_message` and `delete_message`. Together with `continue_auto_dg_flow`, these are among the creation and editing tools of the Remesh connector, which links Claude to the Remesh research platform.